**`UserCostReport.List` in the Anthropic Go SDK (beta)**

`client.Beta.Organization.Analytics.UserCostReport.List` is a beta method of the Anthropic Go SDK (anthropic-sdk-go) that fetches an organization's user cost report. It sends GET /v1/organizations/analytics/user_cost_report. The arguments are a `context.Context` and a query value of type `anthropic.BetaOrganizationAnalyticsUserCostReportListParams`. The result is a `*pagination.ReportPageCursor[anthropic.BetaAnalyticsCostUsersItem]` together with an `error`.

```go
// client is an SDK client; ctx is a context.Context
var query anthropic.BetaOrganizationAnalyticsUserCostReportListParams
report, err := client.Beta.Organization.Analytics.UserCostReport.List(ctx, query)
// report: *pagination.ReportPageCursor[anthropic.BetaAnalyticsCostUsersItem]
```